**The `--bare` flag**

`--bare` is a Claude Code flag that makes a non-interactive run start faster. It gains that speed by skipping CLAUDE.md, skills, and hooks. This makes it the wrong choice for an eval suite that tests agent configuration, since the files it skips are the ones under test. The eval command stays free of the flag, as in this line, where `$eval` is the eval's JSON file:

```bash
claude -p "$(jq -r '.prompt' $eval)" \
  --allowedTools "Read,Edit,Bash(make test)" \
  --output-format json > /tmp/result.json
```